Someone may change or archive a resource in the Console after it was provisioned for the Slack × Claude Managed Agents bridge (anthropics/claude-quickstarts). Claude is told by the quickstart's CLAUDE.md not to jump to `--force` in that case, but to let the user see the reason beforehand. The sign that this has happened is that `ant apply`, the provisioning command of the `ant` CLI, prints `refusing to apply`.